**Q: We only call our tunneled MCP servers from the Messages API, I think. During a breach, is editing those requests all I need on the Claude side?**

Only if no Managed Agent session uses the servers, so check that first. When an MCP tunnel on Claude Platform (research preview) may be compromised, its upstream MCP servers, meaning the servers behind the tunnel, get detached in two places:

- **Managed Agent sessions:** remove the servers from any session that uses them.
- **Messages API requests:** stop passing the servers' URLs in the `mcp_servers` block.

Timing matters as well. Detaching is the second step of breach response, so the tunnel stack should already be stopped, and archiving the tunnel comes next. Claude Enterprise handles a compromised tunnel through its own separate steps.